**Q: How was the day laid out at Code with Claude: Extended Tokyo? Also curious whether everything was in one language.**

The program for 11 June 2026 had three tracks: a Founder stage, a Builder stage and Workshops. Several sessions on the Founder and Builder stages were marked as presented in Japanese. On the Founder stage, that label appeared on "The last mile is the spec" from Tsukumo Labs Inc. and on "Code less, query more with sub-agents and data" from primeNumber Inc. On the Builder stage, it appeared on "How to integrate Claude into your daily life" by Yuta Hayashi of Determinant, Inc.